Lex, an AI-powered writing platform that uses Claude, saw 25,000 new signups within 24 hours of launching its AI-powered features, according to Anthropic's case study of the company. The case study presents this first-day figure as one of its headline results for Lex, whose users include business professionals, academics and creative writers.